**Diagnosing RevenueCat subscription and purchase problems**

"My users can't restore purchases on Android" is the kind of complaint a developer can bring to Claude Code when RevenueCat subscriptions or purchases misbehave. The diagnosis that follows is systematic: it examines how products are configured, how entitlements are wired, how webhooks are set up, and platform-specific gotchas, iOS 18.x StoreKit bugs among them. This work is done by the Troubleshooting agent in the RevenueCat plugin for Claude Code.